`kubectl create secret generic tunnel-setup` stores the setup token, which an Owner creates under **Setup tokens**, when you replace the setup-created certificate authority of a Claude Enterprise MCP tunnel on Helm. Any existing Secret of that name is deleted first, and you paste the token at a prompt. Use your install's name if it isn't `mcp-tunnel`.

```bash
kubectl -n mcp-tunnel delete secret tunnel-setup --ignore-not-found
(
  printf 'Setup token: '; read -rs TOKEN; echo
  [ -n "$TOKEN" ] && printf %s "$TOKEN" |
    kubectl -n mcp-tunnel create secret generic tunnel-setup \
      --from-file=setup-token=/dev/stdin
)
```

Success prints `secret/tunnel-setup created`.